Entering "Q3 roadmap" to open an artifact with that name sends those words as part of the request URL. The same is true when the target is a project or a member, and whether the person uses Claude Enterprise on the web or in an app. Logs might record the URL, and a customer-managed encryption key (CMEK), the key your organization adds to encrypt covered data, might not cover those logs. The behavior belongs to search boxes that look up items by name.